**Q: Three Azure subscriptions, all calling Claude in Microsoft Foundry. One retention setting for the lot, or three? And who can tell me what's set?**

Treat them as three. For Claude in Microsoft Foundry, Anthropic configures what it retains from calls for each Azure subscription, so the subscription is the unit that carries the retention settings. Knowing how one of your subscriptions is configured doesn't tell you how the other two are.

To find out what applies, contact either your Anthropic account team or your Microsoft seller. Both are valid routes for questions about a subscription's retention settings. Ask about each subscription that you use for Foundry calls.